**Token endpoint and body fields for the Claude sign-in code exchange? Python, no SDK method that I can find.**

No SDK covers `auth.claude.com`, so call it over HTTP. In Sign in with Claude (beta), your back end POSTs JSON to the token endpoint, which keeps the ID token out of the browser:

```python
response = httpx.post(
    "https://auth.claude.com/v1/oauth/token",
    json={
        "grant_type": "authorization_code",
        "code": code,
        "code_verifier": stored["code_verifier"],
        "redirect_uri": REDIRECT_URI,
        "client_id": CLIENT_ID,
        "client_assertion_type": "urn:ietf:params:oauth:client-assertion-type:jwt-bearer",
        "client_assertion": client_assertion(),
    },
)
response.raise_for_status()
```

Here `code` comes from the callback, `stored` holds the PKCE verifier saved at the start, and `client_assertion()` reads a short-lived JWT from your identity provider. Public clients omit the two assertion fields, and apps with a client secret send `client_secret` in their place. One caution: an authentication library might skip security checks if you substitute this request for its own.